`ShareSubscription` is the struct that the Zoom plugin's `ScreenShareManager` example, written for the Zoom Video SDK on Windows, uses to record each active screen share. It has four fields: the share action (the object representing one share stream), the sharing user, the share type and an `isSubscribed` flag. Records live in a `std::vector`, and the share action pointer is the key for finding or removing one.

```cpp
struct ShareSubscription {
    IZoomVideoSDKShareAction* action;
    IZoomVideoSDKUser* user;
    ZoomVideoSDKShareType type;
    bool isSubscribed;
};
std::vector<ShareSubscription> activeSubscriptions_;
```